**"Failed to fetch session from Sessions API" after a Claude Code teleport**

*Question:* I'm trying to pull a cloud session into my terminal with `claude --teleport <session-id>`, and it quits with the message below. Did it fail to find my session?

```text
Failed to fetch session from Sessions API: Failed to fetch session logs
```

*Answer:* Claude Code found the cloud session. It couldn't read the session's conversation history from Anthropic's servers, so it didn't open it. The message can follow `claude --teleport`, `/teleport`, or choosing the session in the `/tasks` list. With `claude --teleport <session-id>`, Claude Code prints it and exits with code 1. Run the same teleport again, and report the problem if it fails the same way.